**`x-claude-code-session-id`**

`x-claude-code-session-id` is a request header that Claude Code includes on its API requests. Its value uniquely identifies the current Claude Code session. An LLM gateway can use it to aggregate every request belonging to one session, and it can do so without parsing request bodies. Like the other `x-claude-code-*` headers, the gateway may consume it for routing, attribution, and tracing without forwarding it to the upstream provider.